**I've used other SDKs where one object handles both listening and sending. Am I right that the Zoom Meeting SDK's chat controller is the entry point for both?**

Yes. The Windows chat example in the Zoom plugin for Claude (anthropics/knowledge-work-plugins) lists four methods on `IMeetingChatController`. For listening, `SetEvent(IMeetingChatCtrlEvent*)` registers your chat event listener. For sending, `GetChatMessageBuilder()` returns an `IChatMsgInfoBuilder`, which builds an `IChatMsgInfo`, and `SendChatMsgTo(IChatMsgInfo*)` sends it. The fourth method is `GetChatStatus()`. A condensed version of the example's send path, where `g_chatController` is the controller and `message` is a `const wchar_t*` (the full example also null-checks the builder and the built message):

```cpp
IChatMsgInfoBuilder* builder = g_chatController->GetChatMessageBuilder();
builder->SetContent(message);
builder->SetReceiver(0);  // 0 = everyone
builder->SetMessageType(SDKChatMessageType_To_All);
IChatMsgInfo* msgInfo = builder->Build();
SDKError err = g_chatController->SendChatMsgTo(msgInfo);
```